A nonprofit's communications coordinator keeps her style guide in Google Docs and discusses wording with colleagues in Slack. She looks through the connector list of her brand plugin, finds neither service, and wonders how to add them. In Tribe AI's Brand Voice plugin, Google Drive and Slack are native Claude integrations, so no MCP connector install is needed. They become available as tools once she connects them in Claude Desktop or Cowork. Google Drive contributes shared brand documents, style guides, marketing materials, and Google Docs and Slides. Slack contributes brand discussions, channel searches, pinned brand guidelines and informal voice patterns.